**We call Claude through Amazon Bedrock from Ruby, and I was told the Bedrock client has no way to count tokens. Is that still so?**

No. Anthropic Ruby SDK 2.22.0, released on 2026-12-16, added support for token counting on the Bedrock client. What you heard predates that release, so upgrade to 2.22.0 or later to count tokens through the Bedrock client.

Version 2.22.0 included a second change for Amazon Bedrock: it added IAM user and root user caller types. Both Bedrock additions, token counting and the two caller types, came in that one release of the Ruby SDK.